At summary judgment, the state assigned to each element of a claim shows which side it helps. Where the movant's cell reads `supported` and nothing contradicts it, the element is "summary-judgment ammunition"; where the cell reads `disputed`, it is "MSJ-defeating," MSJ meaning motion for summary judgment. The underlying question, asked element by element, is whether a genuine dispute of material fact exists. This reading of a civil element chart is set out in the `/claim-chart` skill of Anthropic's claude-for-legal repository.